Handling a mixed feed of Claude Managed Agents events in Java takes two steps per event: work out the kind, then read its contents. The Anthropic Java SDK's beta session stream covers the first step with `is...()` methods and the second with `as...()` methods. An agent's message pairs `isAgentMessage()` with `asAgentMessage()`, a tool call pairs `isAgentToolUse()` with `asAgentToolUse()`, a call to an MCP tool pairs `isAgentMcpToolUse()` with `asAgentMcpToolUse()`, and an idle status pairs `isSessionStatusIdle()` with `asSessionStatusIdle()`. Errors and termination are recognized with `isSessionError()` and `isSessionStatusTerminated()`.

```java
if (event.isSessionStatusIdle()) {
    var reason = event.asSessionStatusIdle().stopReason();
}
```